Terminal growth of 2.5-3.0%, aligned with GDP, characterizes one of three scenarios in an Anthropic discounted cash flow (DCF) template. The same scenario applies standard capital expenditure (CapEx) assumptions and the weighted average cost of capital (WACC) currently implied by the market. Revenue grows in line with consensus or management guidance, while operating leverage supports a moderate expansion in margins. In the `dcf-model` skill of the anthropics/financial-services GitHub repository, this scenario is called the Base case and sits alongside the Bear and Bull cases.